An automated post-deploy job at a podcast-hosting service pages someone the instant a connection test fails. Last night it woke an engineer over the analytics assistant's MCP tunnel in Claude Enterprise, which connects through an HTTP forward proxy. By the time she looked, the same test passed.

The job runs the tunnel client's `doctor` command, which shows how the client connects to Anthropic. An `auth` line there can start with `FAIL` for a short while because of a deployment at Anthropic, so a single failure first calls for another run. On Docker Compose, from the deployment directory:

```bash
docker compose exec tunnel-client /tunnel-client doctor --config /etc/tunnel-client/config.yaml
```

A repeat `FAIL` is the one to investigate. The engineer checks the forward proxy's address and the forward proxy settings, then finds the message among the tunnel client errors. After fixing the cause, she runs `doctor` once more.